A mobile game studio wants an agent to fix small bugs in its codebase, which lives in a Git repository. One developer starts from the example agent for accessing GitHub on Anthropic's hosted Managed Agents service. The studio runs a self-hosted Claude Managed Agents server, so she checks what to configure first.

Two settings are involved. To work in a Git repository on a self-hosted server, she allows the Git host in the server's settings.

The second applies to that particular example agent. It also needs `api.githubcopilot.com` on the server's allowlist for MCP servers, the list of MCP server hosts that agents may connect to. Allowing the Git host alone doesn't meet the example's needs, so she makes both changes before starting a session with it.